**Q: I'm new to this. Do I have to re-explain our targets and brand rules every time I use the Supermetrics plugin in Claude?**

The plugin has a skill meant to avoid that. In Supermetrics Ads & Marketing Analytics, listed in the Claude marketplace, business-profile saves a team's marketing targets and context and reuses them. The listing names target CPA/ROAS/CPL (cost per acquisition, return on ad spend and cost per lead), monthly budgets, business type and KPIs (key performance indicators). It also names the fiscal calendar, naming conventions, brand rules and what it calls "known context".